**For my cost spreadsheet: does the 50% batch discount cover only plain input and output tokens, with cached tokens priced as usual?**

It covers all of them. Batch processing on the Claude API takes 50% off every token in the request, including prompt-cache reads and prompt-cache writes. The batch discount and the caching discount therefore stack, and your spreadsheet should halve the cache lines too.

Be careful with the hit rate you assume. Cache hits inside a concurrent batch are best-effort, so don't model every request that shares a prefix as a guaranteed cache read. The price of a cache read also differs by model, so take that figure from the current pricing for the model you are using before you apply the 50%.